**Access Transparency delay: I've heard "2 hours" and also "2 days." Which one is right?**

Each number is correct, because they measure different things. Access Transparency is the record, available through the Compliance API, of Anthropic personnel accessing your data, for everything that it covers.

- **Start of recording:** within 2 hours after Access Transparency turns on.
- **Delivery of an event:** each event reaches your Activity Feed within 2 business days of the access that it records.

The first delay counts from the moment the feature turns on. The second counts from each individual access, and it is measured in business days. An access recorded on a Monday can therefore appear in the Activity Feed as late as Wednesday, assuming an ordinary working week.